# Change request: adopt an Azure Key Vault key for our Claude Enterprise organization

**Summary.** We propose adding a customer-managed encryption key (CMEK), held in our Azure Key Vault, to Claude Enterprise. An Owner or Primary Owner carries out the change in claude.ai.

**Inputs from the Azure team.** Three values are needed: the vault URI, the key name, and the tenant ID.

**Procedure.**

1. Go to `https://claude.ai/admin-settings/data-privacy-controls`, the **Data and privacy** page under **Organization settings**, and find **Encryption keys**.
2. Click **Add key**, enter a **Display name**, and select **Azure Key Vault**. Tick the box confirming that the CMEK documentation has been read, then click **Continue**.
3. Compare the **Organization tag** in the dialog with the tags on our key. The key must have it.
4. Fill in **Vault URI**, **Key name**, and **Tenant ID**. Enter nothing in **Client ID**. Click **Add**.
5. Wait for the check, which can run for 30 seconds.

**Outcomes.** If **Encryption key configured.** appears, click **Done**. If **The encryption key couldn’t be added.** appears, we find the cause and try again.

**Impact.** Our key protects data written after it is added. Some features will be turned off or will behave differently for all users, who need to be told which ones.

**Risks.** The change can't be reversed. We will be unable to remove the key from the organization or put a different one in its place. Should the key be deleted, the data that it protects can't be recovered by Anthropic.

**Trial.** Any test of CMEK takes place in a separate organization before this request is carried out.